The 2xx status range, taken as a whole, is the acknowledgment signal for Claude Managed Agents webhooks. When Anthropic POSTs an event to a registered HTTPS endpoint, any response code in that range marks the delivery as received, and none of them is singled out as mandatory. A Python Flask route can finish with an empty body and status 204, both after handling a new event and after recognizing a duplicate by its top-level `id`:

```python
return "", 204
```